**`organization_id` on Access Transparency log requests: required or optional? And which ID format?**

That depends on the level of your key. Each request to the transparency log (beta) reads exactly one organization's log.

With an organization-level key, the query parameter is optional, because the key reads its own organization's log. If you send it anyway, it has to name that same organization. With a parent-organization-level key, it is mandatory on every request and names one enrolled child organization.

Both the `org_...` tagged ID and the organization UUID are accepted. This curl example uses an illustrative UUID:

```bash
curl --fail-with-body -sS \
  "https://api.anthropic.com/v1/compliance/transparency_log/checkpoint?organization_id=25f6429a-3293-49bf-afed-cb312911554b" \
  -H "x-api-key: $ANTHROPIC_COMPLIANCE_ACCESS_KEY" \
  -H "anthropic-version: 2026-10-21"
```